**Q: Behind our corporate proxy, Claude Code's model responses sometimes never finish. We suspect compression. Can I ask for uncompressed responses, and can I commit that to the project's settings?**

You can ask for them, but not through project settings. Setting `CLAUDE_CODE_DISABLE_RESPONSE_COMPRESSION` to `1` makes Claude Code request uncompressed model responses, and it exists for proxies that leave compressed responses unfinished. Claude Code ignores the variable in project and local settings, so export it in your shell:

```bash
export CLAUDE_CODE_DISABLE_RESPONSE_COMPRESSION=1
claude
```

It is not recommended for self-hosted runners or for Remote Control. You need Claude Code v2.1.331 or later.